The cash flows that feed the discounted cash flow (DCF) valuation in Anthropic's initiating-coverage skill are read from the financial model's DCF Inputs tab. Multiplying EBIT by (1 - tax rate) gives net operating profit after tax (NOPAT); depreciation and amortization (D&A) is then added, while capital expenditure (CapEx) and the change in net working capital are deducted. The figure that results is unlevered free cash flow, as laid out in Task 3 (Valuation Analysis) of the skill in the equity-research plugin of anthropics/financial-services.